**Is there a way to hook Calendly up to Claude?**

Yes. Calendly has a listing in the Claude marketplace, at claude.com/marketplace/plugins/calendly. The listing's short description reads "Manage scheduling and access meeting recaps," and the page carries an "Add to Claude" link that opens in a new tab. With it added, you handle Calendly scheduling and meetings from inside Claude. The description points to two kinds of work. One is scheduling, such as booking meetings and adjusting availability. The other is looking back at meetings through their recaps. The page also names the individual tools, including `meetings-list_events` and `event_types-create_event_type`.